**Should I redo an EFS mark whose type reads `unspecified`?**

*An admin marked one of our customers as eligible by clicking through the Claude Console. In the API the mark's type is `unspecified`, which looks half-finished to me. I was about to mark the customer again.*

There's no need, because that mark counts. An Enterprise Frontier Safeguards (EFS) eligibility mark created in the Claude Console might be listed with the type `unspecified` in the user profile's `policy_attestations` field. Have your code accept that type as a valid mark instead of flagging it.

Keep reading the field with the `platform-efs-attestation-2026-11-05` beta. A request that omits the beta might return `policy_attestations` empty, so it can't confirm the Console mark or any other.